**Why a Claude Code subagent may show only its status remotely**

A subagent that displays just a status on a Remote Control client matches what Claude Code 2.1.251 (August 28, 2026) described for background subagents, and background is the default. Seeing each tool call and result live depended on the subagent running in the foreground. Live streaming of foreground subagent activity to Remote Control clients was the feature that this version introduced, and it left background subagents at status only.